**Q: I'm building an assistant that people could ask for pretty much anything, so I can't guess which MCP servers a conversation will need. Is there an approach that suits that?**

Yes, and yours is the case it suits especially well. Dynamic server management in a Model Context Protocol (MCP) host means the host keeps a registry of servers and connects one only when the model decides it needs that server's capabilities. General-purpose agents benefit because the user's intent isn't known upfront. Start the agent with a minimal set of always-on servers and let it connect others as the need appears. If a user turns out to want CRM work, for example, the Salesforce server gets connected at that point.